Clinical notes can reach Claude in many forms: PDFs, a database query, a FHIR connector, a directory, file paths or text pasted into the conversation. All of them must end up as plain text in `{id, text}` pairs, because the workflow's input contract is the only strict piece. Claude then passes those pairs, the confirmed schema and the unaltered text of `references/rules.md` to the extraction workflow of clinical-note-extract, a skill in Anthropic's anthropics/healthcare repository:

```
Workflow({
  scriptPath: "<this skill dir>/workflows/extract-batch.js",
  args: {
    notes:  [{id, text}, ...],
    schema: <the schema from step 1>,
    rules:  <Read references/rules.md verbatim>
  }
})
```